**I'm wiring up a status badge for Claude Managed Agents sessions. Which states come through, and should I retry myself on "rescheduled"?**

The Managed Agents beta has four session status events:

- `session.status_running`: the agent is actively processing.
- `session.status_idle`: the current task is done and the agent awaits input. The `stop_reason` field explains why it stopped.
- `session.status_rescheduled`: a transient error happened and a retry is under way.
- `session.status_terminated`: the session ended.

On `session.status_rescheduled`, the session retries automatically, so the badge can simply say so. Be careful about labeling `session.status_terminated` as a failure: it follows an unrecoverable error, but archiving the session produces it too.